**Q: I'm new to running agents on the Claude API. How do I know whether a timeout or call limit is safe before I ship it?**

Check it against tasks you've already recorded. For each limit you're considering, count how often it would have fired: how many runs took longer than the timeout, how many used more model calls than the turn cap allows, and how many calls reached your `max_tokens` value. Each of those tasks would have ended with no answer, so the count tells you what the limit costs. For the timeout, the count is one line of Python, where `runs` holds your records and `secs` is each run's duration:

```python
sum(line["secs"] > TIME_LIMIT for line in runs)
```

A limit should sit above what healthy tasks need, so that it catches only runaway ones.